**What has to be carried over when I rewrite a session's tool list, so that nothing gets more permissive by accident?**

Carry over three things: the toolset's `default_config`, the toolset's `configs`, and each custom tool's `permission_policy`. In Claude Managed Agents, the `tools` and `mcp_servers` arrays that you pass to `sessions.update()` on an idle session are full replacements. If you drop those settings, the policy reverts to `always_allow` and the web tools come back on. A toolset entry that keeps its settings looks like this in Python:

```python
{
    "type": "agent_toolset_20260401",
    "default_config": {"permission_policy": {"type": "auto"}},
    "configs": [
        {"name": "web_fetch", "enabled": False},
        {"name": "web_search", "enabled": False},
    ],
}
```

The `mcp_servers` array likewise needs every server that the session should keep.